When GitHub returns a 403 as Claude tries to push, open a pull request, or comment from a Claude Tag channel, open the channel's page and check its **Claude's access** table. A repository marked **Read-only** there doesn't allow those actions. If Claude should be able to perform them, an Owner or Claude Tag admin goes back to wherever the repository's level was set and selects **Read and write**.